**Job variables of the `claude-vertex` GitLab job**

`claude-vertex` is the example GitLab CI job that runs Claude Code on Google Cloud's Agent Platform, part of the beta Claude Code GitLab CI/CD integration. Its `variables:` block sets three values. `CLOUD_ML_REGION` is `us-east5`, the Agent Platform region. `CLAUDE_CODE_USE_VERTEX` is `"1"`. `ANTHROPIC_VERTEX_PROJECT_ID` takes its value from the CI/CD variable `GCP_PROJECT_ID`, which holds the Google Cloud project ID.

```yaml
variables:
  CLOUD_ML_REGION: "us-east5"
  CLAUDE_CODE_USE_VERTEX: "1"
  ANTHROPIC_VERTEX_PROJECT_ID: "$GCP_PROJECT_ID"
```